**`the hooks worker was lost with <mod>'s <event> hook in flight`**

This Claude Code error reports that the hooks worker was lost while one of a mod's hooks was still running. The message fills in two values: `<mod>` is the name of the installed mod, and `<event>` is the event that its hook was handling. The fix is to repair the mod that the message names. One possible cause is that the mod crashed the hooks worker, a case described by the phrase `it crashed the hooks worker`, although that is not the only cause.